An Enterprise plan member with a Standard or Usage-Based Chat seat can exchange direct messages with Claude even without a seat that includes Claude Code, provided that the member also has Cowork. The changelog for Claude Code 2.1.285 lists this as an addition, and the product it belongs to is Claude Tag.